**`/api/alertmanager/{am}/api/v2/`**

This prefix holds Grafana's Alertmanager-compatible endpoints. The placeholder `{am}` is either `grafana` or the datasource UID of an external Alertmanager. Under it, `alerts` lists active alerts and takes `filter` (a matcher such as `alertname="X"`), `silenced`, `inhibited` and `active`. `alerts/groups` returns alerts grouped per notification policy, and `status` returns the Alertmanager config and version. The grafana-api skill in `anthropics/claude-tag-plugins` lists them as follows.

```
GET /api/alertmanager/{am}/api/v2/alerts
GET /api/alertmanager/{am}/api/v2/alerts/groups
GET /api/alertmanager/{am}/api/v2/status
```